Customer-owned storage on Google Cloud Storage for Enterprise Frontier Safeguards (EFS), a beta feature, requires two tools: Terraform 1.9 or later and the Google Cloud CLI. It also places a condition on the Google Cloud project you use, which must have no automation that removes custom roles, grants, or buckets.